**Equipping a Slack channel for Claude from your own systems**

Suppose an approval workflow should hand a team's Slack channel its tools, or a secrets manager should rotate a credential that Claude uses. Both jobs involve a bundle, the Claude Tag object that collects what Claude needs (credentials, domains to allow or block) and that gets attached to a Slack channel. Automation can create that bundle, add its contents, and attach it by calling the Claude Tag API, a beta that organizations on a Claude Enterprise plan can use.